**Pruning a long-running job from history after compaction (C#)**

*My C# agent started an async tool call, compaction at a token threshold happened while it ran, and I later deleted the call from `Messages` because it looked stale. The Claude API now returns an error containing `The block is bound to a different conversation`. Connected?*

Very likely. Editing or removing an async tool call that was running during compaction at a token threshold is one cause of that error, though not the only one.

Leave the call and its latest result as they are in `Messages`, which is the name in the C# and Go SDKs for `messages`. When the job produces more output, send it in new blocks and don't change the existing ones. Your cleanup code needs to skip such calls.